Inside `claude-lock.json`, the lockfile produced by `ant apply` (`ant` CLI 1.30.0 or later), there are three top-level keys. `version` comes first, `origin` holds `base_url`, `organization_id`, and `workspace_id`, and `resources` maps each file path to its `kind`, `id`, `version`, `hash`, and `stamp`. An agent's ID for starting a session is read from here.

```json
{
  "version": 1,
  "origin": {
    "base_url": "https://api.anthropic.com",
    "organization_id": "1b0c2a4d-6c1f-4f0e-9a57-2e8d1c3b4a5f",
    "workspace_id": "wrkspc_01JwQvzr7rXLA5AGx3HKfFUJ"
  },
  "resources": {
    "./agents/summarizer.md": {
      "kind": "agent",
      "id": "agent_011CYm1BLqPXpQRk5khsSXrs",
      "version": "1",
      "hash": "d23251c8d99b3613a64f3f8d87f5fad4",
      "stamp": "1"
    }
  }
}
```